Transaction value is the basis for multiples in precedent transactions analysis (valuation from M&A deal prices), according to the initiating-coverage skill's valuation reference in Anthropic's anthropics/financial-services repository. The multiples are the same as those used in trading comps, but the numerator is the deal's transaction value and the denominator is the target's last-twelve-months (LTM) figure. EV stands for enterprise value.

```
Transaction Value = Equity Purchase Price + Assumed Debt - Cash Acquired

EV/Revenue (LTM) = Transaction Value / Target's LTM Revenue
EV/EBITDA (LTM) = Transaction Value / Target's LTM EBITDA
EV/EBIT (LTM) = Transaction Value / Target's LTM EBIT
```